**Q: Is there an API for handling connector requests in Claude yet, or is that still not a thing?**

There is one, in beta. On December 9, 2026, Anthropic announced in the Claude changelog that admins on Claude Enterprise plans can manage connector requests and list their organization's connectors with the Admin API. The changelog entry is titled "Manage connector requests through the APIs."

Two conditions limit who can use the feature. The connector endpoints are in beta on Enterprise plans, and HIPAA organizations aren't included. An admin on an eligible Enterprise plan can use the endpoints to list connectors and requests, approve or deny a request, and set or remove blocks.